The creator that a self-hosted Claude Managed Agents server records for a resource includes a label for the single sign-on issuer, and log lines identify the issuer by that same label. You choose the label in the `name` field of the issuer's entry in `auth.issuers`, the list of OpenID Connect issuers that the server accepts. The field is mandatory, as are `issuer_url` and `audiences` in the same entry.